Expenses that lack a receipt form the substantiation gap, and a total for them is useful to the accountant who receives a month-end close packet. A sample line from Anthropic's Small Business plugin counts 17 such expenses worth USD 2,140. The plugin's month-end-prep skill finds them with a has-receipt filter in a tool that only searches, returning approval states, receipts, reports and expenses without altering any of them. That tool is Expensify.